**`stop_reason` needs two companions**

`stop_reason` (Java and PHP: `stopReason`; C# and Go: `StopReason`) is where a Claude Managed Agents (beta) client may look for a model refusal or a failed turn. In a session with async tools, where the agent's scripts make tool calls while it keeps working, that field alone isn't enough. Also read `stop_details` on idle events (Java and PHP: `stopDetails`; C# and Go: `StopDetails`), and read the `session.error` events on the session.